**Can I rebuild the body before passing it to `verify`?**

*Our Rust service has middleware that decodes every request into a struct. For Claude Managed Agents webhooks I figured I'd serialize that struct back to JSON and pass the result as `body`. Same data, so it's fine, right?*

Don't do that. The `body` argument must be the raw request body of the webhook delivery, and a re-serialized copy is not the raw body. Have the webhook route capture the body as it arrived and pass it along with the headers:

```rust
let event = client.beta().webhooks().verify(&body, &headers)?; // body: raw request body
```

The middleware's struct isn't needed on this route anyway. This beta Rust SDK method checks the signature and timestamp and then returns the parsed event itself.